**Waiting for a "completed" status that never arrives**

*My scheduler checks a Claude Message Batch for `processing_status == "completed"` and waits forever. Wrong string?*

Yes. The value to wait for in the Message Batches API is `ended`. A Message Batch, which is a group of Messages requests processed asynchronously, reports its stage in the `processing_status` field. A new batch starts at `in_progress` and moves to `ended` once every request in it has finished processing. That change is your cue that the results are ready to retrieve.

`ended` describes the batch as a whole and doesn't mean that each request worked. Individual requests carry their own result type, such as `succeeded` or `errored`. A batch that you cancel shows `canceling` right after the cancellation and also finishes at `ended`.